Some users work in a terminal and won't open a browser, so a Claude for Legal dashboard in Claude Code comes with a markdown version whose Unicode bars show the shape of the summary stats:

```
🔴 ███ 3  🟠 ████████ 8  🟡 ███████████████ 15  🟢 ██████████████ 14
```

The full HTML file is saved as `~/.claude/plugins/config/claude-for-legal/<plugin>/outputs/dashboard-<topic>-<date>.html`, and the user is directed to a browser or, on macOS, to `open <path>`. Both outputs are required by Anthropic's Claude for Legal dashboard template.